**I'm pretty new to this. I have scanned documents saved as PDFs and normal text extraction isn't working on them. Someone told me the PDF skill in Anthropic's research-agent demo suggests OCR as a backup. Is that right, and what would I import?**

That's right. The PDF skill's REFERENCE.md in the research-agent demo of anthropics/claude-agent-sdk-demos gives OCR (optical character recognition, which reads text from an image) as the fallback for scanned PDFs when text extraction runs into trouble. Its example relies on two Python libraries: `pdf2image`, whose `convert_from_path` function turns the PDF into images, and `pytesseract`, which reads the text from those images. The imports are:

```python
import pytesseract
from pdf2image import convert_from_path
```